**Q: My dashboard adds up token usage over every span in our Claude API OpenTelemetry traces, and the total looks far too high. Any idea why?**

The sum is counting the same tokens repeatedly. In Claude API traces, a request's token usage isn't recorded on just one span; it appears on several of the spans belonging to that request. A single Messages API request can have a client span from the Anthropic SDK, a server span from the API, and child spans beneath that, so its usage has more than one place to show up. A query that totals usage across all spans therefore overstates consumption. Rework the aggregation so that each token is counted once instead of summing every span that reports usage.